**Scope of "turn async calls into ordinary calls"**

Turning async calls into ordinary calls is a fix that several Claude Messages API errors ask for, such as `does not support async tools` when you want to keep the model. It leaves each converted call with one final result. The scope follows the fix: when it names a single call, convert only that call. On a message thread, the edits are made in your own copy of the conversation, which you then replay in a new create request.